# Code review: a first Claude API call with the Anthropic PHP SDK

**Submitted change**

```php
use Anthropic\Messages\Model;
use Anthropic\RequestOptions;

$client = new Client();

$message = $client->messages->create(
    maxTokens: 1024,
    messages: [['role' => 'user', 'content' => 'Hello, Claude']],
    model: Model::CLAUDE_OPUS_5_6,
    requestOptions: RequestOptions::with(maxRetries: 5),
);

$textBlock = array_find($message->content, static fn ($block): bool => $block instanceof \Anthropic\Messages\TextBlock);
echo $textBlock->text;
```

**Arguments: approved.** The request passes `maxTokens`, `messages` and `model` to `$client->messages->create` by name. This suits the library, which uses named parameters for optional arguments and requires every parameter with a default value to be set by name.

**Retries: question.** Putting `maxRetries: 5` on the `create` call configures that request only. If the intent was a default for all requests, move it to the constructor. As an example of that form, `new Client(requestOptions: RequestOptions::with(maxRetries: 0))` turns retries off for all requests by default.

**Reading the reply: change requested.** Searching `$message->content` for a `\Anthropic\Messages\TextBlock` is right. The last line, however, assumes that a match exists. Use the null-safe operator:

```php
echo $textBlock?->text;
```

**Value objects: note for the image follow-up.** The author's draft for the next change uses the builder form, `(new Base64ImageSource())->withData('U3RhaW5sZXNzIHJvY2tz')`. The SDK provides such builders, so this is valid. The recommended way to initialize a value object is the static `with` constructor and named parameters, as in `Base64ImageSource::with(data: 'U3RhaW5sZXNzIHJvY2tz', ...)`, where the dots stand for further named arguments.